**The `oncalltool` handler pattern**

`app.oncalltool` is the MCP Apps SDK handler that runs each call to an app tool, a tool Claude uses to change an open MCP App. It receives the tool `name` and its `arguments`, which the handlers don't validate. The pattern checks both, returns a message explaining the correct call if they're wrong, and otherwise updates the view. This TypeScript example needs `<ul id="items"></ul>` in the view's HTML.

```ts
app.oncalltool = async ({ name, arguments: args }) => {
  if (name !== "add_item" || typeof args?.name !== "string") {
    return {
      content: [
        { type: "text", text: "Nothing was added. Call add_item with the item's name as a string." }
      ]
    };
  }
  const item = document.createElement("li");
  item.textContent = args.name;
  document.querySelector("#items")?.append(item);
  return { content: [{ type: "text", text: "Added " + args.name + "." }] };
};
```